If Claude Code runs outside Claude Desktop and doesn't start, one cause is a computer with no provider set while the organization manages Claude Code from the Enterprise Admin Console. In this setup Claude Code takes its provider and credentials from the computer, not from the console's Desktop 3P connection. The Claude for Microsoft 365 add-in has a related limit, since that connection gives it no way to connect. Both effects apply when the console's **Inference provider** for Claude Desktop on 3P is Claude Platform on AWS, so admins should check for both products ahead of saving that choice.